To look at or modify the IP allowlist of an organization, a Go program calls /v1/organizations/ip_allowlist, using GET for a read and POST for a change. With anthropic-sdk-go, the Anthropic Go SDK, each call hands back an `*anthropic.BetaIPAllowlist`. These two requests are the beta methods `Get` and `Update` on `client.Beta.Organization.IPAllowlist`.

```go
// client is the SDK client and ctx is a context.Context.
// query is an anthropic.BetaOrganizationIPAllowlistGetParams value.
allowlist, err := client.Beta.Organization.IPAllowlist.Get(ctx, query)

// params is an anthropic.BetaOrganizationIPAllowlistUpdateParams value.
changed, err := client.Beta.Organization.IPAllowlist.Update(ctx, params)
```